Compaction at a token threshold is a `context_management` edit in the Claude Messages API that shortens a conversation, and it works with async tools. There is one condition: `messages` must not contain a `compaction` block that compaction on demand returned. On a request with such a block, the API rejects threshold compaction. In that case, using the `compaction` parameter again requires turning the async calls into ordinary calls that each have one final result.